A group of colleagues who want to use Claude's chat experience together, under centralized billing and access management, are the intended customers for one of Anthropic's paid plans. That offering is called the Team plan. Before choosing it, the group should confirm that its location qualifies, because the plan is currently available in certain supported locations only.